**We just acquired a company abroad, which brings new ticket types and new languages at once. I figure that means relabeling our data and training more models, whichever tool we choose. Correct?**

That picture fits traditional machine learning (ML). Changing an established ML classifier is laborious and data-intensive, and each supported language typically calls for a separate model or an extensive translation process. Claude differs on both counts. It adapts easily to new classes or revised class definitions without extensive relabeling of training data, and its multilingual capabilities let it classify support tickets in various languages without per-language models or extensive translation. Evolving categories and a global customer base are both indicators for choosing Claude over traditional ML.